**`s3_uri` of an `s3_mount` skill in responses (Amazon Bedrock)**

`s3_uri` names the S3 folder of an `s3_mount` skill, a `skills` entry for an S3 folder that contains skills, in the Claude Managed Agents beta on Amazon Bedrock. In the returned agent object, the value has exactly one trailing `/`. The template variable `{session_id}` is returned as written.

```json
{
  "type": "s3_mount",
  "mount_path": "/mnt/skills",
  "region": "us-east-1",
  "s3_uri": "s3://my-bucket/skills/{session_id}/"
}
```